**Stateless like a single request, or stored?**

*Coming from plain request-and-response calls, I think of the Claude API as keeping nothing between calls. Do Managed Agents sessions behave the same way, and does zero data retention cover them?*

Sessions work differently. In Claude Managed Agents (beta), a session is a stateful resource: its transcript, meaning the record of the conversation and the agent's activity, remains stored until you delete it. A session going idle doesn't remove it, so cleanup is something you do yourself.

As for zero data retention (ZDR), Managed Agents is not eligible. There is exactly one exception, which is self-hosted Managed Agents under Legacy ZDR. Any setup that doesn't match both parts of that exception, self-hosted and Legacy ZDR, should be treated as outside ZDR.